An event planner is organizing a conference that will take months to prepare. Before handing parts of it to an AI agent, she wants to know which model does the work and whether it can keep a long project's details straight. Claude Duet, Anthropic's proactive agent for work, runs on Claude Opus 5.5 by default. Anthropic made two claims about Claude Opus 5.5 when it released Claude Duet from research preview in December 2026. The first was that the model holds context well over long, complex projects, which speaks to the planner's concern. The second was that it was Anthropic's strongest daily driver for knowledge work and computer use. Both are Anthropic's own descriptions of Claude Opus 5.5 as of that date.